**Content Studio: what the plugin is and where to begin**

Content Studio is a plugin from TechWolf that appears on the Claude plugin marketplace at claude.com/marketplace/plugins/content-studio. Its listing describes it as a "content studio for managing thought leadership content with a visual editor, Claude Code skills, and utility scripts."

Eight skills ship with the plugin, each described by what it does and when it should be used: `analyze-performance`, `brainstorm-linkedin`, `brainstorm-opinion`, `content-studio`, `setup-content-studio`, `write-blog-post`, `write-linkedin-post` and `write-opinion`. Two of them brainstorm, three write, and one reviews results. The remaining two deal with getting started, and their similar names make them easy to confuse.

The first, `content-studio`, carries the plugin's own name and serves as its entry point. The listing gives it three uses: understanding the workflow, picking the right content skill, and starting setup for a new author or repository.

The second, `setup-content-studio`, sets up a new content studio for a person. It makes a copy of the plugin template and then adapts that copy through interactive discovery. Three things about the person shape the adaptation: their voice, their themes and their content types.

Someone unsure which of the eight skills fits a job would therefore turn to `content-studio`, while someone who wants a studio created for a particular person needs `setup-content-studio`.